**Key- and profile-named rejections of a Workspace update**

A client that attaches a customer-managed encryption key or a user profile to a Workspace on the Claude API should recognize several codes that come with status 400 in `error.details.error_code`. Two name key validation: `external_key_validation_timed_out` and `external_key_validation_failed`. Two name the user profile: `user_profile_not_found` and `user_profile_cleared`. One names both a key and a profile: `key_profile_mismatch`. All five belong to the beta Update Workspace endpoint.